**One service account, two kinds of access: Claude apps gateway pods on EKS**

Claude apps gateway relays developers' Claude Code sessions to Amazon Bedrock under its own IAM role, so model credentials never land on developer machines. In Anthropic's AWS example (a working example, not a supported production deployment), the way the container obtains that role depends on the compute track. ECS Fargate uses ECS roles. Amazon EKS uses IRSA, short for IAM Roles for Service Accounts.

IRSA ties an IAM role to a Kubernetes service account. The role's trust policy federates on the cluster's OIDC provider and is scoped to `system:serviceaccount:claude-gateway:gateway`, meaning the `gateway` account in the `claude-gateway` namespace. Running `eksctl create iamserviceaccount` builds the role, attaches its policies and writes the role ARN onto the account as an annotation.

The workload has to run under that account. The gateway is a standard Deployment with a Service and an Ingress. It sets `serviceAccountName: gateway`, mounts `gateway.yaml` from a ConfigMap, mounts its secrets at `/secrets`, and points its readiness probe at `GET /readyz`.

At runtime the AWS SDK trades a projected service-account token with AWS STS. Since the EC2 instance metadata service plays no part in that exchange, an egress NetworkPolicy can block `169.254.169.254` for gateway pods.

The same account can also read secrets. The Secrets Store CSI driver's AWS provider reads AWS Secrets Manager with the mounting pod's service account, and it needs two actions: `GetSecretValue` and `DescribeSecret`. It calls `DescribeSecret` while reconciling rotated secrets. A policy that grants only `GetSecretValue` mounts on the first deploy but then misses rotations.